Anthropic's guide "The AI Investment Firm" reports a pattern from the Claude deployments that Anthropic sees. In those deployments, impact grows with the complexity of the work Claude can do. The complexity, in turn, grows with two things the firm controls: the access it has given Claude and the trust it has extended to Claude.